A 60% score on an eval could be impressive or embarrassing, and the missing 40% could stem from the model's limitations or from ambiguous tasks. Telling these apart is difficult unless a competent person's score on the same set is known. For that reason Claude is instructed to ask whether such a measurement exists, in a check called "human baseline" within `references/audit.md`, the audit checklist of the eval-audit-and-sweep skill in Anthropic's cwc-workshops repository.